**Late results are untrusted tool output**

A late result, the `tool_result` block that delivers output for an async tool call on the Claude API after its running result, is tool output and should be handled as untrusted. Repeating the job ID from the running result doesn't change that. The block also travels in a message with the `user` role, but the application must not count such a message as the user approving a risky call, such as a deploy or a payment.